"My test asks for an added scope. Which one do I use against your server?" The message comes from Rafael, who operates a self-hosted Claude Managed Agents deployment for a ferry line's timetable agents. The recipient administers the Keycloak realm that accepts the workload authorization grants this deployment signs.

With Keycloak, the scope to add in the operator's scope test is `roles`, and the request must get `invalid_scope`. Any other outcome is a failed test.

The realm setup explains where to look if that happens. The deployment's client should keep only `basic` from its original client scopes, and `roles` is one of two, along with `web-origins`, that sit on the second page of that list and must be removed. If Rafael's test fails, the administrator fixes that check, and then every test is repeated.